**A hook in Claude Code failed with `Failed to run: Plugin directory does not exist: <path>`, and the message says to reinstall. So I reinstall the plugin?**

Hold off on the reinstall. Run this at the Claude Code prompt first, even when the message recommends reinstalling:

```text
/reload-plugins
```

The failure happens when the directory your session loaded the plugin's hooks from is gone from disk, and in that state the hook doesn't run. Reloading makes Claude Code load the plugin's hooks from the plugin's current directory. Read the reload's output to see whether it worked: `Reloaded:` with no errors line means the hooks no longer point at the missing directory.